Engineers at a drone-mapping company refactor code in Claude Code sessions, while their product sends flight-report prompts through the Claude Messages API. The tech lead wants to know which of this traffic would leave a trace if an Anthropic reviewer opened it.

Both kinds fall under Access Transparency, a feature for eligible customers. Manual views by Anthropic reviewers of prompt and response content sent through the Messages API or Claude Code sessions generate `anthropic_access` events in the Compliance API Activity Feed.

He confirms coverage with three checks. First, each API or feature must be one that zero data retention (ZDR) covers, marked ZDR eligible in the feature eligibility table of Anthropic's data retention guide. Second, the product or platform must appear as covered in the Surface eligibility table. Third, the exclusions still apply, including automated processing, the Files API, the Message Batches API and Amazon Bedrock.